CMEK stands for customer-managed encryption keys. With Enterprise Frontier Safeguards (EFS), Anthropic's beta Zero Data Retention offering, the service that holds these keys matches the cloud through which you use Claude. On Claude Platform on AWS, CMEK is available with AWS KMS. On Claude Models on Google Cloud (Anthropic managed), the keys are in Google Cloud KMS. Attaching such a key is permanent and turns off some features, so check what is turned off first.